**Case comparison: two teams moving to a newer Claude model**

Two teams plan to use `/claude-api hillclimb`, the flow that improves a Claude-powered app by iterating against a fixed eval, to tune their prompts for a newer Claude model. Migration is a valid reason to hill-climb. For both teams, the changes proposed in each round must reflect the new model's breaking changes and behavioral shifts. Their starting points differ.

**Team A: a documentation chatbot with no eval.** The team wants to edit the prompts and judge the replies by eye. The flow stops here, because iterating with nothing to measure is editing and hoping. Team A goes to `/claude-api build-eval` and returns once it holds a script and a baseline number.

**Team B: a coding agent with a handwritten eval.** The eval runs, but it was not produced by `/claude-api build-eval`, so it has never had the audit checks. Team B audits all three parts: the cases, the runner and the grader.

Team B also notices that its eval scores whether the agent writes a plan, while the real goal is a working patch. Planning was only assumed to correlate with success, and the eval ought to measure the outcome being improved.

Suppose that building and testing every patch is too expensive to do in each round. Team B may then keep the planning score as a behavioral proxy, a cheaper stand-in for the outcome. It must say so at the outset, and it must run the winning variant once on the real eval when the loop ends.